**Is one citations flag enough for the whole request?**

*I enabled citations on the first of my three documents and figured the setting would carry over. Also, one brochure has product photos. Are those citable?*

The setting lives on each document block, so set `citations.enabled=true` on all three. In Python, that means adding this key to every document:

```python
"citations": {"enabled": True},
```

It is all or nothing. A single Claude API request cannot mix documents that have citations enabled with documents that have them off, so enabling only the first one is not a supported combination.

The photos are out of reach. Claude can cite text but never images, including images inside a PDF. The brochure's text remains citable.